`read:org_audit` is a read-only scope designed for security-audit integrations. On the Plugins API for Claude Enterprise organizations, it grants every `GET` endpoint, including archive downloads of plugin files. It extends beyond plugins to the User management and Compliance API read endpoints. Marketplace validation is not granted by `read:org_audit`, and neither is any write operation.